A self-employed electrician asks how much he might owe in federal tax for the whole year, and he has no idea which rate applies to him. The tax-season-organizer skill, part of Anthropic's Small Business plugin, builds the answer across two sections of its quarterly estimated tax summary.

The federal income tax estimate section shows adjusted net income, an assumed bracket, and the resulting federal estimate. The bracket defaults to 22%, and the skill attaches a note to confirm it with the accountant, because the figure is an assumption and not his confirmed rate.

The next section, total estimated annual liability, adds two amounts: self-employment tax plus federal income tax. State taxes are not part of that total, and the summary's closing list of assumptions records them as excluded.